The caption writer for a photo-gallery site worked well as a Node.js script. Its developer then moved the same Claude call into the page's front-end code to avoid running a server, and wonders whether the library is meant to be used there.

Out of the box it isn't: the Anthropic TypeScript SDK (`@anthropic-ai/sdk`) has web browser use disabled by default. The reason for that default is to avoid exposing API credentials, such as the API key that the client needs in order to call the Claude API.

The gallery developer can leave the default alone and keep the caption request in one of the SDK's other supported runtimes, such as Node.js 20 LTS or later (non-EOL versions), Cloudflare Workers or Vercel Edge Runtime. The page then asks that back-end code for captions, and the API key stays out of the browser.